**Getting a quick codebase summary from a script with Claude Code**

Suppose a script needs Claude Code to summarize a codebase, produce stream-json output and start quickly. A single command handles it:

```
claude -p "summarize this codebase" --output-format=stream-json --verbose --bare
```

The prompt follows `-p`, the output format is set to `stream-json`, and `--verbose` is on. The speed comes from the last flag, `--bare`, which cuts startup time by roughly a factor of ten compared with the default behavior of looking for local `CLAUDE.md` files, settings and MCPs.